**Handing upload bytes to a parser (Inference hooks file checks, beta)**

Any parser that a Claude Enterprise organization's AI security server runs on an uploaded file is reading hostile-capable input: the caller's bytes arrive unchecked, possibly malformed and possibly built to attack that parser. The server gets the complete file as received by the upload route, in padded base64 (RFC 4648 section 4). In Python, with `frame` as the parsed request body:

```python
import base64

content = frame["file"]["content"]
if content["type"] == "base64":
    raw = base64.b64decode(content["data"])
```

The field holding those bytes is `content.data`, present when `content.type` is `base64`.